A Python alerting job for a museum audio-guide chat crashes now and then while printing why a request to the Claude API missed the prompt cache. It always reads the reason's `type`, but sometimes there is no reason to read.

A cache diagnostics result has three cases. Here `r2` is the response to a `client.beta.messages.create` call that passed the previous response's `id` in `diagnostics={"previous_message_id": ...}`:

```python
diagnostics = r2.diagnostics
if diagnostics is None:
    print("Requests match: no divergence.")
elif diagnostics.cache_miss_reason is None:
    print("Pending: check the next turn.")
else:
    print(diagnostics.cache_miss_reason.type)
```

On such a turn, `None` means that no divergence was detected. A `cache_miss_reason` of `None` means the comparison was still running, which can occur when the response starts very quickly, so it is inconclusive. Only the third branch has a `type`. The field is also `None` on a first turn and on requests that omit `diagnostics`.